**Q: I've heard that reviewers on the Anthropic Python SDK object to code that inspects an exception's message to decide what went wrong. True?**

True. "Matching the text of an error" is the first design mistake listed in CLAUDE.md, the contributor guide of Anthropic's `anthropics/anthropic-sdk-python` repository. The rule reads: "Never tell cases apart by matching text in a `TypeError` or any other exception."

The stated reason is that the text changes without notice, so a branch that depends on particular wording can stop matching. `TypeError` is the named example, but the prohibition covers every exception type.